**`email-agent/agent/data/PROFILE.MD` in the email-agent demo**

The anthropics/claude-agent-sdk-demos repository includes an email-agent demo, and `email-agent/agent/data/PROFILE.MD` is that demo's personal profile file. As it ships, the file holds no profile details. Its entire content is one heading:

```markdown
# Personal Profile - Ask the agent to fill this out
```

That heading doubles as the instruction for using the file: the user is meant to ask the demo's agent to fill in the profile.